**Q: Does the competitive-analysis skill in Anthropic's Market Researcher plugin do any kind of final review, or does it just hand over the deck?**

It includes a final review. The competitive-analysis skill, part of the Market Researcher agent plugin in Anthropic's financial-services GitHub repository, ends with a quality checklist that Claude is told to run before finishing a competitive landscape deck. The checklist has four categories. Prompt fidelity compares the deck with what the user asked for. Data consistency covers whether numbers match their source files and agree from slide to slide. Layout looks for overflowing titles, overlapping elements and clipped text. Content covers citations, fiscal periods, slide titles that state insights, and charts built as real chart objects.